A developer building a travel packing assistant sends one question to Claude, offers it a weather lookup, and is surprised that the reply contains no advice about what to pack. The app was written on the assumption that one call yields one answer.

The Claude Messages API takes a conversation and returns Claude's next message. That next message is not always the final answer. When Claude calls a tool, which is a function that the developer describes in the request and runs in their own code, one answer takes two requests. The first request asks the question, and its response holds the tool call. The second request delivers the tool's result, and its response holds the answer.

The packing assistant's code is responsible for the link between them: it builds the second request from the first response, adding that response's content and the weather result to the conversation.